**Q: A colleague told me Classmethod cut all of its development time by 90% with Claude Code. Is that what was reported?**

No, the claim is narrower than that. Anthropic's customer story on Classmethod, a Japanese cloud integrator, says Claude Code reduced development time by up to 90% for specific coding tasks. Two limits apply: the figure is a maximum, and it covers particular tasks, not development as a whole. A separate number addresses review work. According to the same story, the time Classmethod spent reviewing code fell by up to 80%, which is also a ceiling. When you cite these results, keep them apart: up to 90% for specific coding tasks and up to 80% for code review.